Can an issuer address that is reachable only inside a private network be registered for Workload Identity Federation on Claude Platform? Yes, when Anthropic has no reason to fetch it, since URL constraints cover only addresses that Anthropic connects to. The address is then just matched as text against the JWT's `iss` claim, and an unusual port is fine too. This holds for `issuer_url` under three JSON Web Key Set configurations: `inline` mode, `explicit_url` mode, and `discovery` mode with `jwks.discovery_base` set.